No extra context editing setting is needed on some models to avoid thinking-related misses in the advisor model's cache, part of the Claude API's advisor tool (beta). The misses come from `clear_thinking` using a `keep` value other than `"all"`, which shifts the quoted transcript each turn. Left unconfigured, these models retain every thinking turn: Opus from Claude Opus 4.5 onward, Sonnet from Claude Sonnet 4.6 onward, Claude Haiku 5.5, and the Claude Fable and Claude Mythos models. Setting a different `keep` value explicitly would still cause the misses.